**Where the report's investment recommendation comes from**

The final investment recommendation in an equity research report rests on a price target and recommendation worked out earlier in the process. That same valuation analysis becomes DCF (discounted cash flow) sensitivity heatmaps, a football field chart of valuation ranges and scenario comparison charts in Task 4 (Charts), and it is merged into the finished report in Task 5 (Report Assembly). The step that produces it is Task 3, Valuation Analysis, of the initiating-coverage skill in the anthropics/financial-services repository.